Two accounts under one AWS organization can pass a Claude Sonnet 5.5 conversation between them without the API dropping its thinking blocks (Claude's encrypted reasoning) for coming from another account. The same holds for accounts that share a Google Cloud organization or a Claude Platform parent organization, and for Claude Haiku 5.5, Claude Fable 5.2, and Claude Mythos 5.2. The connection is made automatically, and accounts related in this way are called linked accounts.